Four moments call for deliberately trying to break the restrictions in a Claude product: ahead of launch, after a change of model, after a change to the prompt, and after a change to a feature. The outcomes of these attempts should be recorded. This routine is known as testing the limit, and it is among the guardrails that keep a non-promptable offering's product-enforced limits working.